**Glossary: terms met when setting up Claude in Microsoft Foundry**

**Claude in Microsoft Foundry.** The offering that gives Azure customers access to Claude models through Azure-native endpoints and Azure-native authentication. Costs are managed through the customer's Azure subscription.

**Claude Consumption Unit.** The unit in which Claude usage on Foundry is billed. Payment goes through the Azure Marketplace.

**Hosting option.** A choice made while configuring a Claude deployment. There are two values, Hosted on Azure and Hosted on Anthropic. Anthropic operates the inference service under either value, and the option decides whose infrastructure that service runs on.

**Hosted on Azure.** The Anthropic-operated service running on Azure infrastructure. It is the recommended option for most workloads. Its model list is partial: some Opus, Sonnet, and Haiku models.

**Hosted on Anthropic.** The Anthropic-operated service running on Anthropic infrastructure. All Claude models available on Microsoft Foundry can be deployed this way. It is intended for workloads that depend on a model hosted only on Anthropic, or on a feature available only when hosted on Anthropic.

**Deployment type.** Either Global Standard or US Data Zone Standard. Hosted on Azure accepts both. Hosted on Anthropic accepts Global Standard alone, which rules out pairing it with US Data Zone Standard.

**RBAC role.** An Azure role-based access control assignment on the Foundry resource. A developer needs one, for example **Foundry User** or **Cognitive Services User**, before working with Claude there.

**Foundry portal.** The web interface at https://ai.azure.com/. Access to it, like an active Azure subscription, is a prerequisite.